**I like to warm up each board member before the meeting. My plan was to send everyone a few slides from the deck Claude Cowork made. Is there a better way?**

Ask Claude Cowork for personalized pre-briefs. After building the deck it already holds the quarter's full context, so it can draft a Slack message for each board member around what that person cares about most.

In Claude Academy's example, the CFO gets the revenue reconciliation and the Apex partnership economics. The product lead gets the consolidation impact and engineering velocity, and the customer advocate gets the churn story and NPS data. The prompt ends with an explicit instruction: "Personalize each one — don't just cut the same deck three ways."